# Troubleshooting streamed output with Resumable Messages

These entries apply to streaming requests that enable Resumable Messages, the Claude Platform beta behind the header `resumption-2026-10-08`. A resumption token lets a follow-up request, the resuming request, continue an unfinished turn.

## The same text appears twice

A stream can contain deltas marked `replayed: true`. Leave such a delta out of the display if its output was already shown. The block itself is still assembled from every delta, replayed or not. This Python helper keeps the two jobs apart. The caller passes in the delta's text, its replayed flag, and whether that output is on screen.

```python
def handle(text, replayed, already_shown, block_parts, show):
    block_parts.append(text)  # every delta builds the block
    if not (replayed and already_shown):
        show(text)
```

## Text from a failed stream doesn't match the retry

Each retry of a resuming request that the API serves generates new output. Remove the new output of the failed stream from the display. A served retry is also billed, and it can run server tools again.

## The connection dropped during the first request of a turn

No token exists yet, because a token arrives only at the end of a response. The first request can't be resumed. Use the error recovery approach for streaming messages.

## Old text remains after starting the turn again

Starting again is one way to handle an unfinished turn without a usable token. The request goes out with no token and without the blocks of the turn. The display should match, so remove the turn's output from it. This cleanup is wider than the one after a failed stream, which covers only that stream's new output.